Some findings about an uploaded plugin marketplace `.zip` do not fail the check, and Validate Plugin Marketplace Archive groups them by plugin. In the example report, a single finding pairs a code with text:

```json
{
  "error_code": "marketplace_sync_zipball_symlink_dangling",
  "message": "message"
}
```

Items like this fill a `warnings` array, which sits beside the plugin's `name` as declared in `marketplace.json`. Those per-plugin entries make up `plugin_warnings`, and they leave `valid` unaffected. Use of this Plugins API method needs Claude Enterprise; Claude Platform (Claude Console) and HIPAA-readiness organizations are excluded.